Two published program categories, "Drug and countermeasure discovery and preclinical support" and "Bioinformatics, computational biology, and research data infrastructure", are named together in the opening line of a use case template for binder design teams. The work filed under them is designing de novo protein binders computationally and screening them in silico, aimed at named targets from the declaring organisation's own discovery portfolio. That template belongs to Binder Gauntlet, a guide in Anthropic's GitHub repository anthropics/life-sciences.